An engineer on a recipe app wrote a small estimator that adds up the user's message, her ingredient-lookup definition, and the calls and results exchanged. It keeps coming in a few hundred tokens low.

The missing item is the tool use system prompt. Whenever a Claude API request uses `tools`, the API automatically includes this special prompt to enable tool use. Its size depends on the model and on `tool_choice`, the parameter that governs whether Claude may or must call a tool. On Claude Opus 5, for example, it is 286 tokens for `auto` or `none` and 406 tokens for `any` or `tool`.

That figure does not cover tool definitions, `tool_use` blocks or `tool_result` blocks, so she keeps counting those. She adds the system prompt tokens to the normal input and output tokens to get the request's total cost.